To learn which address an MCP server's hostname resolves to for a Claude Enterprise MCP tunnel, run a lookup like the following with your own server's name:

```bash
dig +short docs-mcp.example.corp
```

A pod in the cluster is the place to run it on Helm; otherwise, use the host where the proxy runs. This lookup is the first diagnostic step whenever the tunnel's proxy reports `IP validation failed`.